Students deciding which abilities to build and showcase for their careers can count one more: their fluency with AI. It is worth developing and worth highlighting, because it is becoming a valuable career skill in itself. Claude Academy calls it AI Fluency and makes this point in "AI in career planning," a lesson in the AI Fluency for Students course.